An incident ticket at a property-management firm reads: "Maintenance-request sorter phrasing its summaries a little differently since last week. Suspect Anthropic retrained the model." The sorter has run steadily on `claude-opus-4-6` through the Claude API, and the deploy log shows no edits.

The on-call engineer can set the retraining theory aside. Anthropic keeps the weights fixed for a given model ID, and an updated model would arrive under a new ID. `claude-opus-4-6` is the pinned snapshot of Claude Opus 4.6.

When a previously stable model ID shows unexpected behavioral differences, the most likely cause is an update to serving infrastructure. That term covers the components around the model, such as the request router, safety classifiers and sampling logic, and updates to them occasionally cause minor observable differences. The engineer should record that as the probable cause, noting that it is likely and not confirmed.